**Annotated session: finding out which tag keys exist (Python SDK)**

In Claude Enterprise, project tags (beta) label claude.ai projects for usage and cost reports. Each tag is a category, called a tag key, plus a value. This session looks up the categories, with an Enterprise Admin API key stored in `ANTHROPIC_API_KEY`.

```python
import anthropic

client = anthropic.Anthropic()

for tag_key in client.beta.organization.apps.project_tag_keys.list():
    print(f"{tag_key.key}: {tag_key.id}")
```

```text
team: tkey_011CBw5RtN2mKq8sHbYx3LdZ
cost_code: tkey_011CApj74oBi3YEPAowfXi4W
```

**Why `team` printed first.** The request lists active tag keys with the newest at the top. `team` was created at `2026-11-12T16:40:09Z` and `cost_code` at `2026-11-06T18:02:00Z`. One response contains at most 20 tag keys unless more are requested.

**What sits behind a printed line.** The response has a `data` array and a top-level `next_page` field, which was `null` here. The `cost_code` line came from this entry in `data`:

```json
{
  "type": "project_tag_key",
  "id": "tkey_011CApj74oBi3YEPAowfXi4W",
  "key": "cost_code",
  "allow_any_value": false,
  "created_at": "2026-11-06T18:02:00Z",
  "archived_at": null
}
```

**Which fields to save.** Keep `key` for setting or removing a project's tags, because those requests use the name. Keep `id` for adding a value to the tag key's list. Keep `allow_any_value` too, although the script doesn't print it. The `false` above means that projects can take only values on the list for `cost_code`, which claude.ai shows as **Predefined values only**. A `true` appears in claude.ai as **Any value** and accepts every valid value other than archived ones.